The canary step of `modernize-verify`, a command in the code-modernization plugin for Claude Code, runs the tests against deliberately broken code. Claude copies a module to a scratch folder outside `modernized/` and `analysis/`, breaks one line that matters (a rounding mode, a threshold by one, a comparison) and runs the tests that cover it. The run's XML or raw log is kept in `analysis/$system/equivalence/canary/<module>/`, where `$system` is the system name, so its failures can be compared with the clean run's. A `Canary:` line in the notes is a claim and is not counted.